**Regional (CRIS) routing: what a request must satisfy**

Regional routing, labeled CRIS, sends Claude traffic on Amazon Bedrock's `bedrock-runtime` endpoint through a specific geography. It has two requirements. First, the `global.` prefix of the model ID is replaced with a regional prefix, and that prefix must be one the particular model takes. Second, the request goes to an AWS region that the prefix covers. The ID `us.anthropic.claude-opus-5-6` sent to `us-west-2` meets both. On Claude 4.5 and later models outside AWS GovCloud, regional endpoints cost 10 percent more than global ones.